**A property search that returns whole database rows**

A real estate assistant's listing search hands back every column for each home: internal row pointers, audit timestamps and image metadata. The developer sees conversations filling with data that nobody asked about.

What a tool returns to Claude should hold only high-signal information. Bloated responses waste context and make it harder for Claude to extract what matters. Two changes apply. First, he identifies each home by a semantic, stable identifier such as a slug or UUID, and drops the opaque internal reference. Second, he keeps only the fields Claude needs to reason about its next step.

His trimmed result for one home looks like this:

```json
{"listing": "maple-street-12", "price_usd": 420000, "bedrooms": 3}
```

With the Messages API on Claude Platform, this shorter content is what he sends back in the `tool_result` block.